**Three culprits: serializer, filter, stream parser**

Serializers, filters, and stream parsers are the application code that can alter Claude's assistant turns on models with preserved thinking. A serializer may drop block types it doesn't recognize, or reorder, merge, or split blocks, which changes what came before every later block. A filter may skip thinking blocks that look empty. A stream parser you wrote yourself may lose a thinking block that received no text. The Claude SDK's stream helpers retain that block.